**Batch processing: what happens to async tool requests**

In batch processing on Claude Platform, async tools are unsupported. Two things disqualify a Messages API request: the wait tool (the async tool whose name is always `wait`) and a `status` field on a `tool_result` block. A batched request with either one doesn't get the 400 error that async tool misuse returns elsewhere. It ends with an `errored` result instead. The remedy is to take the request out of the batch and send it on its own.